**intent.md in the AI-native SDLC playbook**

In Anthropic's AI-native SDLC (software development lifecycle) playbook on Claude Academy, `intent.md` is the Markdown proto-spec that kicks off the software development process. It captures three things in the originator's own terms: what is wanted, why it is wanted, and under which constraints. The file is human readable, version controlled, and immediately consumable by the next stage, which is Stage 2: Design.